To note which request produced a given result on Claude Models on Google Cloud (Anthropic managed), inspect the headers of the response. This offering, operated by Anthropic and accessed through a Google Cloud project, returns a request ID on responses that are successful. The header to look for is `request-id`.